**Q: Could someone spell out the nesting, level by level, for setting the auto permission policy on a Managed Agent's agent toolset in Go? The type names are enormous.**

Three values nest inside the toolset struct of a Claude Managed Agent (beta, Go SDK). The outer one is `DefaultConfig`, of type `anthropic.BetaManagedAgentsAgentToolsetDefaultConfigParams`. It holds `PermissionPolicy`, a union whose type is `anthropic.BetaManagedAgentsAgentToolsetDefaultConfigParamsPermissionPolicyUnion`. Within the union you select the `OfAuto` variant, a pointer to an empty `anthropic.BetaManagedAgentsAutoPolicyParam`.

```go
OfAgentToolset20260401: &anthropic.BetaManagedAgentsAgentToolset20260401Params{
    DefaultConfig: anthropic.BetaManagedAgentsAgentToolsetDefaultConfigParams{
        PermissionPolicy: anthropic.BetaManagedAgentsAgentToolsetDefaultConfigParamsPermissionPolicyUnion{
            OfAuto: &anthropic.BetaManagedAgentsAutoPolicyParam{},
        },
    },
},
```

That makes auto the agent toolset's default policy. The block is one element of the `Tools` slice passed to `client.Beta.Agents.New`. Of the three nested values, only `OfAuto` takes a pointer.